**Troubleshooting Keycloak with Claude Managed Agents grants**

These entries apply to a Keycloak realm that accepts the workload authorization grants signed by a self-hosted Claude Managed Agents deployment. The `answer` values appear in the session's deployment log.

**A call that must work gets `invalid_client` or `invalid_grant`.** Clock drift can cause either one. Compare the clock on Keycloak with the clocks on the deployment's servers; the difference must be under 30 seconds. If the `answer` is `invalid_grant` during testing, also confirm that you restored the **Custom audience mapping** value on the deployment's client. One test changes that value deliberately, and `invalid_grant` is the result it must produce while the change is in place.

**Grants fail after the deployment was upgraded.** Ask the operator whether `sub` or `platform` has a new value. Each agent's Keycloak user is linked by the grant's `sub`, and a client profile limits `platform` to `managed_agents`. Grants keep failing until the links or the profile match the new value. Arrange for the operator to tell you before an upgrade.

**A removed key still works.** A new key set goes in two places right away: the identity provider and the deployment's client. After the replacement, open that client's **Settings** tab and click **Save**. Without that click, a removed key can keep working.

**A stopped agent still calls the MCP server.** Check that every user the operator named is disabled. Even then, a token issued earlier can work for 5 more minutes, unless the MCP server introspects the token each time.